**Valid values for `unattendedLimitMinutes`**

`unattendedLimitMinutes`, in `/etc/claude-desktop-ssh/settings.json` on a Linux SSH host, gives the time that Claude Desktop's remote server and its engines may run with no connection. The value is a whole number of minutes with no quotes.

```json
{"unattendedLimitMinutes": 60}
```

Values from 1 to 14 count as 15, and more than 43200 (30 days) counts as 43200. `0`, a negative number, a fraction, and an empty file are errors. Each connecting device needs Claude Desktop 6.6395.0 or later.